An academic adviser remembers a student who looked for a course on artificial intelligence and came back confused by a list from the art department. That was how Syracuse University's old class search behaved, according to Anthropic's case study. The system was keyword-based, so a student typing "AI" would get painting classes, because the letters a and i appear together inside the word "painting." Clementine is the tool that took over from keyword search at Syracuse. Built on Claude Opus 4.6, it accepts natural language queries and runs them against millions of rows of institutional data, so the student can ask for an AI class in a plain sentence, add a preferred time such as Wednesday afternoons, and get results fitted to that schedule.